The scheduling rules of Anthropic's Claude for Manufacturing plugin let a skill say it is safe to run unattended and describe the morning-report run as overnight. That is the intended cadence, and it shapes correct behavior: the production-day boundary, the freshness banner and the fallback date range. A skill may not claim that it schedules itself or report a scheduled run as having happened. "Chain 3 runs this overnight" describes the design, while "I have scheduled the morning report" would be false.